**Lost my local copy of a report, but I uploaded it to Anthropic's Files API last week. Can Python fetch it back for me?**

No. The Claude Python SDK has `client.files.download(file_id)`, but it works only for files created by the code execution tool or by skills. Files that you uploaded yourself can't be downloaded.

For a file that the code execution tool or a skill created, the call looks like this:

```python
file_content = client.files.download("file_011CNha8iCJcU1wXNR6q4V8w")
file_content.write_to_file("output.txt")
```

Your uploaded report is still usable in other ways, as long as it hasn't been deleted or expired. You can reference its `file_id` in a `document` block of a Messages API request, or look up its `filename` and `mime_type` with `client.files.retrieve_metadata(...)`.